**Q: Staring at an empty system prompt in the agent-sdk-workshop's Freeform breakout. Any examples to learn from?**

Look at the other breakouts in the same repository. In Anthropic's agent-sdk-workshop, those exercises come pre-configured, with tools selected, a prompt written and mock data supplied, so their configs are worth mining for patterns. Their system prompts are the most useful part. Freeform asks you to write your prompt from scratch in `config.py`, and reading finished prompts shows you patterns you can adapt to your own use case. You can still keep your first version small: the suggested start is three sentences of prompt with one tool category enabled.